**Earlier layout (Claude Desktop, Code tab)**

The earlier layout of the Code tab in Claude Desktop is the one where a new session shows the environment above the prompt box instead of under it. It has no saved local environments, the stored entries that hold variables for local Claude Code sessions in the current layout. To set environment variables for local sessions in the earlier layout, use the local environment editor: hover over **Local** in the selector and click the gear icon.